**Case study: comparing autumn 2025 with autumn 2026**

A platform lead at a company with a Claude Console organization wanted October 2025 next to October 2026, in tokens and in dollars.

The 2026 half came from the Usage and Cost Analytics API (beta), through `/v1/organizations/analytics/usage` and `/v1/organizations/analytics/cost`. The 2025 half could not. `starting_at`, which is required, has two lower bounds: 2026-01-01, and 456 days before the request. The team turned to the legacy Admin API reports, `GET /v1/organizations/usage_report/messages` and `GET /v1/organizations/cost_report`. Both are still supported, neither has a date floor, and a Console organization is the only kind that has both.

Priority Tier needed a footnote in each year. The company had a Priority Tier commitment, and the reports treat it unevenly:

| Report | Priority Tier treatment |
| --- | --- |
| `/analytics/usage` | Requests appear as `service_tier: "priority"` |
| `/analytics/cost` | Zero token cost; no commitment fee |
| `usage_report/messages` | Included |
| legacy `cost_report` | Costs left out |

The dollar comparison therefore described spend without Priority Tier on both sides.

A sister company on Claude Enterprise asked to copy the method and found no equivalent. Its legacy reports under `/v1/organizations/analytics/` (`usage_report`, `cost_report`, `user_usage_report`, `user_cost_report`) share the new endpoints' earliest date and 456-day lookback, along with the 4-to-24-hour delay. They couldn't reach October 2025.